**Replay after a 404: from the original first message or from the summary?**

*Q: My client keeps a local transcript so it can rebuild a Claude message thread on a 404. The thread was recreated from a compaction summary. Where does replay begin now?*

A: Begin at the `assistant` message holding the `compaction` block. Once you create a thread from a threshold compaction summary, that message is the start of your copy of the conversation, and it's the point to replay from after a 404 error. To continue normally, use the `id` of the new thread's first response. The `id` of the response that delivered the summary returns a 404, because the API never stored it. Keep sending the `compact_20260112` edit and both beta headers (`message-threads-2026-08-12`, `compact-2026-01-12`). This applies on the Claude API, Claude Platform on AWS, and Claude in Microsoft Foundry.